Inbound for Anthropic's own sales team runs on one of the company's products, according to Anthropic. That makes the sales team an internal user of the same suite of composable APIs that Anthropic offers developers on the Claude Platform for building and deploying cloud-hosted agents at scale. The product in question is Claude Managed Agents.